Section 9.4.3, Analysis of the Secondary Endpoint(s), belongs to the FDA clinical protocol template in the clinical-trial-protocol skill of Anthropic's anthropics/healthcare repository. For each secondary endpoint, it asks the protocol to note whether the analysis depends on the findings of the primary endpoint. It also asks for a definition of the measurement or observation and how it is calculated, if that is not readily apparent. The scale (nominal/binary/categorical, ordinal, interval) is to be described, along with whether the endpoint is a single endpoint/summary measure or a repeated measure.